**Q: Our production service is pinned to `claude-opus-4-5-20251101`. Do we have to upgrade to a 5-series model before we can define tools?**

You can stay where you are, because `claude-opus-4-5-20251101` supports tool definitions. The stable feature for defining tools on Claude Platform lists these models:

- Fable: `claude-fable-5-2`, `claude-fable-5-1`, `claude-fable-5`
- Mythos: `claude-mythos-5-2`, `claude-mythos-5-1`, `claude-mythos-5`, `claude-mythos-preview`
- Opus: `claude-opus-5-6`, `claude-opus-5-5`, `claude-opus-5`, `claude-opus-4-8`, `claude-opus-4-7`, `claude-opus-4-6`, `claude-opus-4-5-20251101`
- Sonnet: `claude-sonnet-5-6`, `claude-sonnet-5-5`, `claude-sonnet-5`, `claude-sonnet-4-6`
- Haiku: `claude-haiku-5-5`, `claude-haiku-4-5-20251001`

If you upgrade later to a 5-series model on this list, such as `claude-opus-5-6`, tool definitions are supported there too.